A QA engineer notices that an automated sorter handled a report well except for one missing tag. He could fix the tag silently or leave a comment, and he isn't sure what kind of comment would actually help.

A demonstration of Warp's issue triage agent, published on claude.com on August 26, 2026, shows a useful one. On a sample GitHub issue, the agent's inner skill (the file holding its domain knowledge) did a solid job but missed one label, "ready to spec." That label signals that a contributor can start building product and technical specs against the issue. A maintainer on the Warp team caught the gap and left feedback directly on the issue, where the work was happening. He explained both what he expected and why he expected it, which made the feedback actionable and easy for the agent to absorb later.